"Be maximally thorough" is a prompt instruction with a measured price. Evals of a Claude-powered app showed per-case cost rising by 39% when the prompt contained it, and the mechanism was tool calls that the task did not need. It belongs to the group of action-triggering instructions, prompt lines that lead to more work being performed. The number comes from representative benchmark evals and should be re-measured on the developer's own eval.